**Cross-session messages and consent**

A cross-session message is text that Claude in one Claude Code session writes to Claude in another. On arrival, Claude Code informs the receiving Claude that the text came from another session and not from you. The message never counts as your consent. It therefore can't approve anything, and it can't answer a pending permission prompt in the receiving session on your behalf.